**Side by side: an EFS workspace and a workspace on Anthropic-managed storage**

One organization on Claude Platform (the Claude API, set up in the Claude Console) can run both kinds of workspace, because Enterprise Frontier Safeguards (EFS) is turned on one workspace at a time. EFS is in beta and gives eligible organizations Zero Data Retention. Sealed Safety Data, meaning encrypted prompts, responses and model reasoning, goes to a bucket that the customer owns.

| Question | EFS workspace | Anthropic-managed storage |
| --- | --- | --- |
| Where are encrypted prompts and responses kept? | In your bucket | With Anthropic |
| Does a person see content during automated safety monitoring? | No | No |
| Anthropic Human Review | Always off | Can be turned off on Claude Platform |
| Who looks at what monitoring finds? | People at your organization | With the review on, a small, specialized team at Anthropic can |

The third row is the one most often misread. Turning on EFS removes Anthropic's human reviewers, but it doesn't remove the automated check, which looks for patterns of misuse across many requests. That check belongs to Anthropic, and an EFS customer can't plug in classifiers of its own.

Access Transparency answers a separate question: whether Anthropic personnel accessed your data. It records such access only for the things within its coverage, and on Claude Platform data in customer-owned storage falls outside the record. A team looking for entries about the contents of its EFS bucket will therefore find none.